**Sending several photos to one QuickDesign image or video job**

An agent that needs to feed more than one photo into a single image edit or video render has a direct way to do it in QuickDesign. The QuickDesign skill, found in the anthropics/claude-plugins-community repository, states that both nano-banana-2 image edits and Seedance 2.0 reference-to-video (R2V) generation take multiple reference images. Each photo gets its own copy of the same flag, `--reference-image`, whether the command is `quickdesign image generate --model nano-banana-2` or `quickdesign video generate --provider seedance`.

```bash
quickdesign image generate \
  --model nano-banana-2 \
  --reference-image /path/to/avatar.jpg \
  --reference-image /path/to/product-side.jpg \
  --reference-image /path/to/product-top.jpg
```